An instance of `ConversationManager`, a class you define with the Anthropic Python SDK, makes `claude-opus-5-6` appear to remember earlier turns. Its `send` method stores each user and assistant message in a list and resends that whole list with every request. The memory lives in the client, because the Claude Messages API is stateless. In this run, the second request includes the first exchange, so the model can recall "Alice".

```python
conversation = ConversationManager(
    client=anthropic.Anthropic(),
    model="claude-opus-5-6",
    system="You are a helpful assistant."
)

response1 = conversation.send("My name is Alice.")
response2 = conversation.send("What's my name?")  # Claude remembers "Alice"
```